**Are there bucket attach errors that come from how our Anthropic organization is configured, not from the bucket being broken?**

Three codes in `error.details.error_code` fit that description when you attach customer-owned storage through the Admin API for Enterprise Frontier Safeguards (EFS, beta):

- `baa_confirmation_required`: the organization has a Business Associate Agreement (BAA). Turn on EFS in the Claude Console and select the checkbox about protected health information.
- `workspace_policy_violation`: your organization's policy refuses the request, for example because it requires Anthropic Human Review. Change the policy first.
- `storage_profile_mismatch`: the bucket and the workspace must have the same user profile, or both must have none. Follow the `message`.

Unless the `message` lists saved changes, a request failing with any of these codes leaves everything unchanged.